The setup file for Enterprise Frontier Safeguards (EFS, beta) comes from the Claude Console and is run by a cloud admin. On Claude Platform on AWS, running it does three things: it creates the Amazon S3 bucket, creates a key, and gives Anthropic access. The work then passes to an Organization Admin, who connects that bucket in the Claude Console and attaches a key if one is being used.